Claude-issued assertions in Enterprise Managed Auth are identity JWTs that Claude signs so that a user can be connected to an MCP connector without OAuth consent, on Claude Team and Enterprise plans. When a user is removed from the customer's Claude organization, Claude stops signing these assertions for them. Access tokens that your authorization server already issued stay valid, though, so the token lifetime bounds how long that user keeps access.